**Approval alone does not give people access**

Being approved for an Anthropic verification program is not the final step toward using it. The sequence has three parts: the organization applies and is approved, Anthropic issues something to the organization, and the organization then has to assign that item to a group of its own people. Until that assignment is made, it can't be used. The item Anthropic issues is called a "program" or a "grant."